"It's one page and every director agrees, so what could possibly go wrong?" asks an operations lead who is arranging board sign-off on a contract without holding a meeting.

The `/written-consent` skill, part of the corporate-legal plugin in Anthropic's claude-for-legal repository, answers this in the brief it gives non-lawyers who haven't yet consulted an attorney. It names four risks: an invalid consent, breach of fiduciary duty, a signature defect, and a conflict not properly handled.

The same brief suggests three questions for him to put to the attorney. Is a written consent the right vehicle? Are there missing recitals, the background "WHEREAS" statements that explain why the board is acting? Do the charter or bylaws permit consent for this action?

These points matter because, as the skill states, executing a written consent binds the entity and becomes a corporate record.